**Does the thinking budget count as part of the cached prompt?**

*I figured `budget_tokens` was just a request setting with no link to caching. Our chat app has a "think harder" button that raises it mid-conversation.*

It does count. With extended thinking on the Claude API, the `budget_tokens` value is part of the cached prompt. When your button moves the budget from, say, 2048 to 8000 on a later turn, the messages cached under the earlier value miss, which shows up as cache hits dropping to zero.

Choose a single `budget_tokens` value when the conversation begins and send that same value on every request in it. In your app, that could mean letting the user pick the thinking level before the chat starts.